The Lusha plugin is recommended by its Claude marketplace listing for four jobs. The first is building prospect lists, the second is researching accounts before a call, and the third is qualifying inbound leads. The fourth is natural language prospecting inside Claude, where the user describes the prospects wanted in ordinary words. Lusha is a B2B database and sales intelligence platform.